A manual agentic loop suits Claude API developers who want to own the entire cycle of requests and tool calls, beyond the cases of approval, logging and conditional execution. One motive is control that the SDK tool runner does not expose: a custom transport, request shapes the SDK cannot build, or per-token streaming on SDKs whose runner lacks it. Another is avoiding a beta dependency, since the runner is in beta. A third is control flow that doesn't fit the runner's per-turn hooks, for example interleaving unrelated work mid-loop.